Quest text for an indie role-playing game is generated by Claude, and the monthly API spend has outgrown the studio's budget. The lead programmer's whiteboard plan splits the job among a planner model, a writer model and an editor model.

In an eval-driven cost-reduction search, meaning a search that scores every candidate on the app's own eval, such a team of models is called a multi-model topology. It is Step 6, the final lever. Caching health, the prompt audit, the walk across models and effort levels, the prompt climb on the frozen model, one cheaper re-probe and the joint confirm all come first. Even then, a team gets eval runs only after a task-shape preflight, a check of whether the task matches a documented exception. The usual outcome is that no team is adopted, so the studio shelves the whiteboard plan and starts with its cache.